**My contract is a Word file. The LegalZoom plugin for Claude can take that without me converting it to PDF, correct?**

Correct, as long as the file is in DOCX format. The LegalZoom plugin's `/review-contract` command analyzes contracts supplied in any of three forms: PDF, DOCX or pasted text. You can attach the DOCX file or paste the contract's wording into the conversation, then type the command:

```
/review-contract
```

The result is an AI-driven risk assessment of the agreement, which the plugin's listing says includes confidence scores and disclaimers that it does not constitute legal advice.